**Telling Claude how far to take a task**

Naming a task tells Claude what to build but not how complete the result should be. A developer using a current Claude model can state that too. After "Create an analytics dashboard," the prompt can continue with "Include as many relevant features and interactions as possible. Go beyond the basics to create a fully-featured implementation." That longer form is the better prompt, because language asking for more detail and quality can improve the output. The added words are called modifiers.